**Q: How do I attach a workspace to a federation rule through the Claude API?**

Send a POST request to the Add Federation Rule Workspace endpoint, with the ID of the federation rule in the path:

```
POST /v1/organizations/federation_rules/{federation_rule_id}/workspaces
```

The request has to be authenticated with an OAuth access token that carries the `org:admin` scope. An Admin API key is not accepted for this endpoint. There are two ways to obtain a suitable token: run `ant auth login --scope org:admin`, or get one through a workload identity federation (WIF) rule. Anthropic's guide "Manage WIF with the Admin API" is the related documentation for this call.